**Timeline: will the old text still be there?**

Retention in a Claude Managed Agents memory store (beta) is easiest to see on a calendar. A memory version (`memver_...`) is the snapshot that each change to a memory leaves behind. Follow two memories that an operator manages with the `ant` CLI.

**Day 0.** The operator runs `ant beta:memory-stores:memories create` twice, adding `/team/glossary.md` and `/team/release-steps.md`.

**Day 2.** Both get a correction through `ant beta:memory-stores:memories update`.

**Day 10.** The release steps are deleted during a cleanup. Their versions stay in the store.

**Day 20.** A teammate wants the release steps back. The day 2 version is 18 days old and falls inside the 30 days for which every version is kept. The teammate retrieves that version and sends its `content` to create, `POST /v1/memory_stores/{memory_store_id}/memories`. Update is not the call for this case, because the parent memory has been deleted.

**Day 45, had nobody asked on day 20.** The day 2 version is now 43 days old. Past versions might be deleted once 30 days have passed, and bringing back a deleted memory depends on the wanted version still being retained. Recovery might no longer be possible.

**Day 90.** The glossary is still live and has not changed since day 2. `ant beta:memory-stores:memories retrieve` shows its latest content. Its history benefits from the one exception to the 30-day rule: recent versions of a live memory are always kept, whatever their age, so a rarely edited memory might retain history from months ago.

That exception is stated for live memories and their recent versions only. To hold on to anything else beyond 30 days, the operator exports the versions through the API.